If a contributor to the anthropics/terraform-provider-anthropic repository learns of something that makes their representations to Anthropic, PBC inaccurate, they have agreed to tell the company. The duty applies to facts or circumstances the contributor becomes aware of, and it reaches inaccuracy in any respect. This commitment is section 8 (Notification) of the Anthropic Terraform project's Individual Contributor License Agreement v2.2.